**Briefing: Claude Models on Google Cloud (Anthropic managed)**

Anthropic announced in its changelog that Claude Models on Google Cloud (Anthropic managed) had become available. The entry was titled "Claude Models on Google Cloud is now available" and was filed under the Engineering department and the API account type.

**What it is.** The offering is the Claude API itself. Anthropic operates the API, as the words "Anthropic managed" in the name indicate, and the customer reaches it through their own Google Cloud project.

**What Google Cloud provides.** Two Google Cloud services take on administrative roles. Google Cloud IAM controls access, which means it governs who can use Claude through the project. Google Cloud Marketplace handles billing. Anthropic's one-line summary of the offering reads: "The Claude API, operated by Anthropic, with Google Cloud IAM for access and Google Cloud Marketplace for billing."

**Who it concerns.** Anthropic addressed teams that already run on Google Cloud. A team in that position uses Claude through the access and billing it already has.

**Model feature named in the announcement.** Fast mode is available for Claude Opus 5.5 on Claude Models on Google Cloud (Anthropic managed).